The reference dev container for Claude Code lives in the `.devcontainer` directory of the `anthropics/claude-code` repository on GitHub. It brings together four pieces: the Claude Code CLI, a firewall for outbound (egress) traffic, persistent volumes, and a shell based on Zsh. Treat it as a working example. It is not a maintained base image, and its purpose is to show how those parts fit together so that you can carry them over to your own configuration.